# Review: a draft of project instructions for a Claude Code project

In Claude Code Projects (public beta), project instructions are the brief sent to each new thread and to Claude in the project conversation. A teammate proposed this draft:

```text
Work on the payments API. Keep it fast.
The payments-api build commands are listed below.
```

**Purpose and place are vague.** State what the project is for, which repositories it uses, which branch to start from, and how to name pull requests.

**Nothing defines "done".** Say how a thread checks its own work.

**Two cases are uncovered.** A thread needs to know what to do when something is missing and what requires your go-ahead.

**The build commands are misplaced.** Rules about one repository belong in its `CLAUDE.md`, which every cloud thread reads at the start when the repository is part of the project.

Suggested revision:

```text
This project holds p95 latency for the payments API under 200 ms, in the payments-api repository.

- Branch from main and open one draft pull request per thread.
- Before you call work done, run `make test` and `make lint` and paste the summary lines in your final message.
- If you can't reach something you need, such as a repository, a secret, an API, or a connector, say exactly what's missing in your first message and stop. Don't substitute, mock, or guess.
- Don't merge, force-push, or change CI configuration without asking me in the thread.
```

To apply it, click the gear in the project header and paste the text under **General > Project instructions**, or ask Claude to change the instructions. Later, when you correct a thread, also tell Claude to remember the correction. It goes into project memory, Claude's notes about the project, and later cloud threads start with it.